Records held in Gong, Salesforce, Zendesk, Intercom or Snowflake can be brought together for Claude to analyze through pre-built integrations, and those five are examples rather than the full list. CSVs and other files, the bulk ingest API and targeted web content obtained through Exa are the remaining ways in. All of these feed Rippit, a Claude marketplace plugin that loads and stores large datasets.